Tidying up after a finished design review keeps failing in an interior-design app. The cleanup role was given the delete and archive permissions for agent conversations, yet it cannot detach one item from a conversation or shelve one side thread. On Claude Platform on AWS, those calls change something inside a Claude Managed Agents session, so the IAM action they need is `UpdateSession`. `DeleteSession` and `ArchiveSession` act on the session as a whole and do not authorize them. `UpdateSession` covers these sub-resource writes:

```text
POST   /v1/sessions/{id}/events
POST   /v1/sessions/{id}/resources
POST   /v1/sessions/{id}/resources/{id}
DELETE /v1/sessions/{id}/resources/{id}
POST   /v1/sessions/{id}/threads/{id}/archive
```

The fix is to add `aws-external-anthropic:UpdateSession` to the role. The same grant also lets the role post events into sessions. CloudTrail logs all five routes as Data events.